An HR systems analyst is building a tool that adds new hires to their team's chat room and takes departing staff out. Adding works in testing, but he wonders whether removal needs a different kind of permission. For account-level Zoom Team Chat channels it does, according to the granular OAuth scope tables in the Zoom plugin from Anthropic's knowledge-work-plugins repository.

Listing channel members uses `team_chat:read:list_members` or `team_chat:read:list_members:admin`. Inviting members uses `team_chat:write:members` or `team_chat:write:members:admin`. Both of those come in a plain and an admin form.

Removal is narrower. The account-level endpoints "Remove a member" and "Batch remove members from a user's channel" each list a single scope:

```
team_chat:delete:member:admin
```

No plain variant appears for those two account-level endpoints, and one scope covers both single and batch removal. His tool needs that admin scope for its offboarding step.